Which beta header works for discounted refusal retries regardless of the platform that serves Claude? Two do. They are accepted on Amazon Bedrock and Amazon Bedrock (bedrock-runtime), on the Google managed and the Anthropic managed versions of Claude Models on Google Cloud, on Claude Platform on AWS, on Microsoft Foundry and on the Claude API. A shared retry library for the fallback credit beta on the Messages API can therefore use `fallback-credit-2026-07-01` or `fallback-credit-2026-06-01` on all of them.